**Tool names and the permission rule format in Claude Code**

Claude Code gives Claude a set of built-in tools for reading code, editing files, running commands and fetching web content. In ordinary conversation Claude mostly picks the right tool itself, so a prompt can describe the goal without naming a tool. The exact names matter in configuration, where you decide what Claude may use.

Permission rules are written as `ToolName(specifier)`. The tool name says which tool the rule governs, and the specifier narrows it to particular uses. One format works in every place that takes such a rule:

- `permissions.allow` and `permissions.deny` in settings
- the `/permissions` interface
- the CLI flags `--allowedTools` and `--disallowedTools`, the first of which pre-approves tools in a script
- the `allowedTools` and `disallowedTools` options of the Agent SDK
- the `allowed-tools` frontmatter of a skill (a reusable prompt-based workflow)

What goes inside the parentheses varies by tool. Shell rules hold a command pattern: `Bash(npm run *)` covers the Bash tool and the Monitor tool together, while PowerShell commands have their own form, as in `PowerShell(Get-ChildItem *)`. Other rules match a name of some kind. In `Skill(deploy *)` it is the skill name, in `Agent(Explore)` it is the subagent type, and in `WebFetch(domain:example.com)` it is the domain being fetched.

Some rules have no parentheses. `WebSearch` accepts no specifier, so web search is permitted or refused in its entirety. The bare spelling also matches every use of other tools, such as `ExitPlanMode`, which presents a plan for approval, or `ShareOnboardingGuide`, which uploads `ONBOARDING.md` and is available to claude.ai subscribers on Team and Enterprise plans.